A retired bus driver is about to co-sign an apartment lease for his granddaughter and wants to improve his credit first. He has read general advice about credit scores, but it doesn't tell him where he personally is strong or weak, so he doesn't know what to work on.

The Intuit Credit Karma plugin in the Claude marketplace is meant for that gap. Its listing says that users can "see how you're rated on each" of the key factors affecting their credit score, including payment history, credit utilization, credit age, credit mix, new credit inquiries, and total accounts. The listing gives the purpose of these ratings as helping users "take action toward improving your credit."

For the bus driver, a rating on each factor is more specific than a single overall number. The plugin is added through the "Add to Claude" link on its marketplace listing.